**Q: Is there a log of Ask Claude conversations in Claude for Government? I expected the service to keep full transcripts.**

The Claude for Government service doesn't log or keep the questions asked in Ask Claude, the answers, or the data that Claude read. For this admin portal panel, it records:

- Who asked
- When they asked
- Which kinds of data Claude read
- Counts, such as tokens used

That describes the service's own records. What Anthropic keeps from model requests is a separate matter, covered under data storage and retention for Claude for Government.